**Opening one subfolder of a blocked home directory folder**

Tomás writes a technical blog and keeps rough material in `~/notes`. He wants Claude Code to stay out of that folder, apart from the finished posts in `~/notes/public`. His deny list contains:

```text
Read(~/notes/**)
Read(!~/notes/public/**)
```

The finished posts are still unreadable. A permission pattern that starts with `!` is a gitignore negation, which carves an exception out of earlier deny or ask rules. Claude Code reads it relative to the current directory even when `/`, `~/`, or `//` follows the `!`. The negation therefore can't reach a rule anchored with one of those prefixes, and his second line carves nothing out of the first.

Tomás can remove both lines and deny only the subfolders he wants closed, using home-relative rules such as `Read(~/notes/drafts/**)`. No exception is then needed for `public`.